**Q: I sent `"workflows": null` to switch off dynamic workflows on my Claude Managed Agents agent, and they're still on. Bug?**

It's working as designed. In a `multiagent_20261001` block (beta; not on Amazon Bedrock), `null` resets a setting to its default, and the default for `workflows` is enabled. Sending `null` therefore turns on dynamic workflows, the feature that lets the agent write programs that run many agents. To turn it off, disable it explicitly:

```json
{
  "multiagent": {
    "type": "multiagent_20261001",
    "workflows": { "type": "disabled" }
  }
}
```

The setting stays off until an update turns it on again. `subagents`, which controls delegation to other agents, behaves the same way: `{"type": "disabled"}` turns it off and `null` turns it on. Sessions that already exist keep the setting they copied at creation.